**Got a spreadsheet of past tickets with hand-assigned categories. How do I score Claude's predictions against that column in Python?**

Pass the known label into the classifier as a second argument. In Anthropic's ticket routing evaluation example, `actual_intent` comes from the test case and is compared with the `intent` extracted from Claude's response:

```python
def classify_support_request(ticket_contents, actual_intent):
    ...
    correct = actual_intent.strip() == intent.strip()
    return summary, intent, correct, usage
```

The comparison is string equality after trimming surrounding whitespace, so your labels have to match the intent names in the prompt, such as `Order Tracking`. Four values come back: the one-sentence summary, the predicted intent, the `correct` flag, and `usage`, the token statistics for the call. Those give you what you need to measure accuracy and cost per classification.